Priya has built websites for years but has never sent a request to a language model from code. She has one free afternoon and wants to use it learning how Claude could become a feature in her recipe app.

The Claude Academy course Claude Platform 101 suits both her starting point and her schedule. It teaches building on the Claude Platform beginning with the very first API call, with the aim of making Claude part of your product. The course consists of 13 lessons and 1 quiz, and it takes about 1.5 hours, so it fits inside her afternoon. Priya will find it listed first under "Start here" on the Claude Platform page at academy.claude.com/products/platform.